Cloud scheduled tasks in Claude Code (formerly routines, currently in research preview) do not execute on the user's computer. They run on cloud infrastructure that Anthropic manages, or on an organization's self-hosted environment when they are routed there. Because the saved prompt, repositories, and connectors run remotely in either case, a task keeps working after the user closes their laptop.